Grace has a pile of loose files for her research lab: two commands, an agent and a hook. She wants to turn them into a proper Claude Code plugin and does not know which folders to create or what to call things.

The plugin-structure skill in Anthropic's plugin-dev toolkit is intended for starting a new plugin, organizing components or configuring the plugin manifest. The manifest is the `plugin.json` file, and the skill covers its format and all of its fields. It also explains the standard plugin directory structure and auto-discovery, and how to organize the component types: commands, agents, skills and hooks.

Two further topics address Grace's naming and path questions: file naming conventions with best practices, and usage of `${CLAUDE_PLUGIN_ROOT}`, the variable for portable paths, throughout the plugin.